A board member at an insurance company is reading two proposals. One files AI code-writing agents under minor efficiency purchases for the developers, and the other makes them part of the company's strategy for 2026. She wants an outside view on which framing to back.

Anthropic's 2026 Agentic Coding Trends Report offers a forecast on this choice. Organizations that treat agentic coding, where AI agents write code under human orchestration, as a strategic priority in 2026 "will define what becomes possible," it says. Those that treat it as an incremental productivity tool "will discover they are competing in a game with new rules." This is Anthropic's prediction about 2026 and not a measured result, and she can weigh it as such. It favors the second proposal's framing over the first.